**"Run clean-up": an example Claude skill**

"Run clean-up" is an example of a well-scoped skill (written instructions Claude opens when a job matches) in Claude Academy's AI Fluency for Scientists (beta) course. Its instructions read:

```
Turn this plate-reader export into a table with the columns well, sample, replicate and value. Flag any replicate that differs from the others by more than 20%, and add one summary row per sample. Change no values, and list any rows you couldn't place.
```

The skill is verifiable because you can spot-check the values against the export.